Account Context and Conversation Starters close the contact profile in the contact-research skill of the partner-built Common Room plugin (anthropics/knowledge-work-plugins). The first is 1–2 sentences on the status of the contact's company. The second offers 2–3 openers that are specific and backed by signals, meaning real Common Room data about the person.

```
**Account Context**
[1–2 sentences on their company's status]

**Conversation Starters**
[2–3 specific, signal-backed openers]
```